An event-ticketing company's certificate service exports each certificate and its private key together as one password-protected binary archive. A developer who is connecting Claude to the seat-map tools has that archive and doesn't know what to hand over.

The setup is an MCP tunnel in Claude Enterprise, and the company issues the server certificate itself. That is the only case in which the server certificate requirements apply. They call for two separate files:

- `tls.crt`, PEM-encoded
- `tls.key`, PEM-encoded, with no passphrase on the key

The developer therefore has to split the archive, convert both parts to PEM, name them `tls.crt` and `tls.key`, and make sure that the export doesn't leave a passphrase on the key. A team that doesn't issue its own server certificate has no need to apply these rules.